**Shutting down and upgrading a Zoom Contact Center integration**

Before upgrading a Zoom Contact Center integration, a developer should read the release notes again for methods that were renamed or deprecated. On shutdown, the integration should close its channel session and free its service resources cleanly, and an iOS integration should also forward app lifecycle callbacks. The advice comes from the cleanup and upgrade step of the Zoom plugin's Contact Center Web preflight runbook, `RUNBOOK.md`, in Anthropic's knowledge-work-plugins GitHub repository.